Approved and prohibited actions are a part of defining agent boundaries in Anthropic's "Zero Trust for AI Agents" guide. The guide says to write down what an agent is permitted or denied rather than leave it implicit. An agent allowed to read customer records, summarize information and draft responses has clear boundaries, while one with vague permission to "help with customer service" does not. The list must also be implemented at a granular enforcement level, through permissions.